# The life cycle of a Sign in with Claude app

Sign in with Claude is a beta feature that lets people sign in to your product with their Claude account. It runs through an OAuth app that you create in the Claude Console, and the app's stage decides who can use it.

**Testing.** Every new app begins here, and sign-in works only for its test users. The app's creator counts as one from the start. Colleagues need to be listed like anyone else: open the **Settings** tab, find **Test users**, type the email address of each person's Claude account, click **Add**, and finish with **Save changes**. A test sign-in as one of these people has two signs of success. Claude's approval page displays your app's name, and the token response includes an `id_token`.

**In review.** A submitted app shows this status unless Anthropic approves it immediately. Test users keep their access while the review runs, and the result usually arrives by email to whoever published the app.

**Active or Not approved.** An app that passes review reads **Active**, and any Claude user can sign in. One that reads **Not approved** stays restricted to test users, and you contact Anthropic support to request another review.

**Back in review.** A live app returns to review when you give it a new name, logo, or homepage, or add a redirect URI (the address the browser returns to after sign-in) that the domain rules don't exempt. Such edits save at once. People can usually keep signing in meanwhile, though the homepage's hostname stands in for the app's name and logo.

Publishing and changes work differently for organization-only apps, apps that also offer Linked billing, organizations that Anthropic invoices, and organizations whose default workspace is in the EU.